**Get Google-Managed Project Data Controls (Claude API, beta)**

Get Google-Managed Project Data Controls is a Claude API endpoint that takes a Google Cloud project's `project_number` in its path:

```
GET /v1/organizations/providers/google/projects/{project_number}/data_controls
```

It gets that project's encryption keys and storage buckets for Claude on Google Cloud's Agent Platform. The status of each region comes with them.